CMEK attachment, the step that links a customer-managed encryption key to a Claude Platform workspace, can't be undone. The workspace keeps that Google Cloud KMS key for good: you can't detach it, and no other key can take its place. Claude Enterprise has the same rule at a wider scope and an earlier moment. There the key binds to the entire organization as soon as it is added. Should the key be deleted later, Anthropic can't recover the data it protects.